A message in the terminal does not always mean that adding a claude.ai connector from Claude Code has ended. Most messages halt the process, but some are printed while it goes on. If you see `MCP server has the same address`, `Claude Code can't tell yet whether`, `Your claude.ai account already has a connector`, or `Claude Code couldn't check the claude.ai connector directory`, the command continues. These all come from `claude mcp add --web`, which registers a remote MCP (Model Context Protocol) server as a connector on your claude.ai account and stops by default at its messages.